**Q: HTTP 400 from Claude Opus 5.6. I've ruled out prefill, sampling params and forced tool use. So it can't be my settings, right?**

It still could be. Those three are good first suspects, because forced tool use, prefill and sampling parameters are all settings that can make Claude Opus 5.6 (`claude-opus-5-6`) return a 400 error. They are examples, though, and not necessarily the complete set. Compare your request against "Request requirements" at https://platform.claude.com/docs/en/models/opus-5-6/migration-guide#request-requirements.

Two other causes deserve a look. Editing earlier turns while sending thinking blocks back can produce a 400. On the Claude API, so does a request that fails the model's data retention requirement: Claude Opus 5.6 needs 30-day retention unless your organization is eligible to use it with zero data retention.